Priya, a marketing coordinator, mentions `@Claude` in a Slack channel and gets a notice that the feature is turned off. She forwards it to the IT colleague who runs Slack, and he replies that it isn't something he controls.

Many fixes for Claude Tag, the product that answers `@Claude` mentions in Slack channels and DMs, end with sending something to "your admin." In Claude Tag troubleshooting, that phrase means the person who manages the organization's Claude account at claude.ai. This is often a different person from the Slack administrator, which explains why Priya's first message reached the wrong desk.

Since Priya doesn't know who manages the claude.ai account, her next step is to ask whoever set Claude up in the Slack workspace. She can then send the notice to the Claude admin.